**Q: My report counts a Slack channel as "Claude off" whenever `enabled` comes back `null`. A coworker says that's wrong. Is it?**

Your coworker is right. By default, the Claude Tag API (a beta limited to Claude Enterprise organizations) returns stored values, and there a `null` tells you one thing: this channel or workspace doesn't store that setting itself. It doesn't tell you whether Claude is on, because the value can come from the workspace, your Slack defaults or the built-in default, which is `true` for `enabled`.

Base the report on a `GET` with `include_inherited=true`. That read returns the values that apply after inheritance, and in it `enabled` and `guest_policy` are never `null`. Other settings, such as `model`, can still be `null` when no level sets them.